During development, a handler often runs under a hostname that resolves only on the developer's machine or inside a private network. Such an address cannot serve as the target for Claude Managed Agents webhooks, the POST requests Anthropic sends when a resource changes state. The handler must be exposed at a publicly resolvable hostname, over HTTPS, on port 443. Those requirements apply to the URL field of the webhook endpoint.